**New to this. If Haiku pulls numbers out of a financial PDF for me, can I see where they came from and what it couldn't find?**

One worked example does both. In the sample output of the Claude Cookbook recipe "Using Haiku as a sub-agent" (published March 13, 2024), the Claude Haiku 5.5 sub-agent that read Apple's Q1 FY2023 PDF put a citation under each net sales table, such as:

```
**Source:** Net sales by category, Condensed Consolidated Statements of Operations (Unaudited).
```

It flagged gaps too. The filing or release date was "not explicitly stated", although the statements covered the three months ended December 31, 2022, and the PDF did not include Q4 FY2023 or full-year figures.